**`allowed-tools` in Claude Code skill frontmatter**

The `allowed-tools` field in a Claude Code skill's `SKILL.md` names the tools that Claude can use without asking permission once the skill is invoked. The grant is temporary. The field is optional and accepts three forms: a space-separated string, a comma-separated string, or a YAML list. This example pre-approves the `Read` and `Grep` tools with the space-separated form:

```yaml
---
name: my-skill
description: What this skill does
allowed-tools: Read Grep
---
```